**Q: New to Claude Code. It launched fine with my `--model` value, then my first message gave "There's an issue with the selected model". Wouldn't a typo have failed at launch?**

No, a clean launch doesn't prove the name is valid. Claude Code doesn't reject a mistyped value up front when it comes from the `--model` flag, the `ANTHROPIC_MODEL` environment variable, or the `model` setting. The session starts, and the first request produces that error.

On the Anthropic API, you can get a warning suggesting the closest name, when the value nearly spells a model name or alias and doesn't begin with `claude-`. Recheck your spelling, or use an alias, as in `claude --model opus`.